**Q: I'm handing my Claude Science analysis to a colleague. If I export it, she gets everything including the raw data, right?**

Not the raw data. When you ask Claude to export a Claude Science analysis, the export holds four things: a summary, the notebook, the package list and the results. Your input data files are left out. If your colleague needs those files, you'll have to get them to her separately. To create the export, ask Claude for it in the chat where you did the analysis.